**`wslInheritsWindowsSettings`**

`wslInheritsWindowsSettings` is a Claude Code managed setting that extends Windows organization policy to WSL on the same machine. Without it, Claude Code in WSL reads only the Linux path `/etc/claude-code`. Set it to `true` in either admin-only Windows location: the HKLM registry key `HKLM\SOFTWARE\Policies\ClaudeCode` or the file `C:\Program Files\ClaudeCode\managed-settings.json`. In the file it looks like this:

```json
{
  "wslInheritsWindowsSettings": true
}
```